**`tabs` in a `browser_state` block (Claude Messages API)**

`tabs` is the array in a `browser_state` block (part of `tool_result` content for a browser toolset member call) that lists all tabs open after the call. It is the full inventory, not a delta. The array holds at most 100 entries and may be empty. Whenever it has entries, exactly one carries `active: true`.

```json
{
  "type": "browser_state",
  "tabs": [
    {"tab_id": "a", "title": "Home", "url": "https://example.com"},
    {"tab_id": "b", "title": "Pricing", "url": "https://example.com/pricing", "active": true}
  ]
}
```